HTTP status 403 alone does not reveal which endpoint-specific error occurred when a Claude API request to remove an organization member fails, because the beta Remove User endpoint (`DELETE /v1/organizations/users/{user_id}`) has two of its own codes under that status. A client tells them apart by reading `error.details.error_code` from the response body, where the value is either `api_key_requester_unconfirmed` or `sandbox_egress_restricted`. General HTTP errors can occur too.